**If I pick "Install extension" when Claude Code asks to use my browser, do I lose the task I'm in the middle of and have to start over?**

You keep it. Choosing **Install extension** in the "Claude wants to use your browser" prompt opens the Claude in Chrome install page in your browser and begins a guided setup. Add the extension, wait for it to connect, then select "Continue with browser tools". Claude resumes the same task, now working in your browser.

If you'd prefer not to install it mid-task, set things up later: add the Claude in Chrome extension from the Chrome Web Store (version 1.0.36 or later) and launch Claude Code from your shell with:

```bash
claude --chrome
```